`created_at` on a Connector Request Block, in the beta Connectors API for Claude Enterprise organizations, is an RFC 3339 datetime string giving when the block was last set. Setting the block through the API while one is already present leaves the value as it was. The value does move when an owner declines the connector with a block again in claude.ai.